A deployment pipeline for a pet-insurance quoting agent has exactly one Helm step after its "stop servers" stage, and each dry run of the maintenance procedure ends with nothing serving requests. The servers autoscale on Kubernetes.

For self-hosted Claude Managed Agents, one step isn't enough. When autoscaled servers have been stopped for an upgrade, a rollback or a restore, the server's usual `helm upgrade` command leaves them at zero replicas. The pipeline needs two consecutive runs. The first adds these options, and any retry after a failure must include them too:

```bash
--set server.autoscaling.enabled=false --set server.replicas=2
```

The pipeline then waits until the servers are ready and runs the same `helm upgrade` without those options, which switches autoscaling back on. During that second run, the server count briefly falls to one.